When a problem on your GitHub pull request could be solved in more than one way, don't expect a question asking you to choose among the options. With no instructions from you, Claude Code's pull request agent aims to settle on an approach itself. Making that choice without asking is the default for PR Steward, which works in repositories where it is turned on.